**Q: We use `tool_addition` heavily to bring in tools mid-conversation. Will that work on any Claude model we route to, say Claude Sonnet 5?**

It will not work on Claude Sonnet 5. Mid-conversation `role: "system"` messages are accepted only by the models listed on Anthropic's Mid-conversation system messages page, and Claude Sonnet 5 is an example of a model missing from that list. `tool_addition`, `tool_removal` and `clear_at` go along with those messages, so an unlisted model does not accept them either. Check each model in your Claude API route against that page. For an unlisted model, leave the system messages out of its requests only, and put the instructions and tools still in force in its top-level `system` and `tools`.